For weeks, a volunteer moderator in the MCP Discord has scrolled past a channel where nobody posts. She would like to close it but has no idea whom to ask first.

SEP-1302 (created 2025-08-05, Final) addressed this problem in Model Context Protocol governance. Many working groups in the old CWG (Community Working Groups) and Steering models had gone stale since creation, served no real purpose and needed retiring. The SEP introduced facilitators, an informal self-nominated role that shepherds or speaks for a group, along with optional maintainers, who officially represent the MCP steering group. It also gave community moderators the right to retire groups. With at least informal leadership in each group, the moderator has someone to consult, and she can easily decide to retire the group if everyone agrees to proceed. The SEP records the design as accepted and omits later changes.